**One of our people signed in to Claude Desktop under a partner company's Enterprise org yesterday, and now she can't switch to ours on her laptop. Our other users are fine. What happened?**

The partner organization probably blocks other accounts in Claude Desktop. When another Claude Enterprise organization has that block turned on and yours doesn't, a user who uses Claude Desktop signed in to that organization can't then switch to your organization on the same computer login. Your other users may be unaffected simply because devices already running on your Enterprise Admin Console configuration remain on it until their user signs out or switches away. To restore access, ask the partner's administrators to put your organization's ID on their **Allowed organizations** list.